`retrieve_metadata` is the exact method name that the Anthropic Python SDK uses for reading the details of one Claude Files API file. You pass the file's ID as a string and get back an object describing that file. Its `filename` attribute holds the name, and its `mime_type` attribute holds the MIME type.

```python
file_info = client.files.retrieve_metadata("file_011CNha8iCJcU1wXNR6q4V8w")
print(f"Filename: {file_info.filename}")
print(f"MIME type: {file_info.mime_type}")
```

The method lives on `client.files`, which needs no beta header with SDK 0.124.0 or later.